Getting a summary of an uploaded report from Python involves two blocks in one user message: the instruction as text, and a pointer to the stored file.

```python
uploaded = client.files.upload(file=Path("report.pdf"))
response = client.messages.create(
    model="claude-opus-5-6",
    max_tokens=16000,
    messages=[{"role": "user", "content": [
        {"type": "text", "text": "Summarize this report."},
        {"type": "document", "source": {"type": "file", "file_id": uploaded.id}},
    ]}],
)
print([b.text for b in response.content if b.type == "text"])
```

The answer sits in the response blocks whose `type` is `"text"`. The pointer, used for PDFs and text documents in the Claude Files API, is a `document` block with a `file` source. `client.files` requires Anthropic Python SDK 0.124.0 or later.